`always_ask` is a Claude Managed Agents (beta) permission policy under which a tool call needs your client's permission. The `auto` policy can produce the same wait, but only in the case where the server reaches no determination about the call. Either way, the client gives its answer, permission granted or refused, in a `user.tool_confirmation` event whose `tool_use_id` names the call. In a multiagent session, a subagent's request for permission is cross-posted to the primary thread, the session-level event stream.